**Q: For my write-up, can I say two Claude API prompt variants "behave identically" because their gate scores match to the digit?**

No; say that they tied on that metric. A tie is metric-relative, meaning it describes the measure you compared and nothing else. In one measured ablation of a cleaned prompt opener against the same opener plus a forced-reasoning ritual, the variants tied exactly on the held quality gate, yet the partial-credit diagnostic still moved. The ritual was judged dead weight, but only at the scale that test could detect. An accurate report names the gate on which the variants tied and mentions any secondary diagnostic that shifted, rather than claiming the two prompts are equivalent in every respect.